**Q: I want Claude Code to be more knowledgeable about the thing we're working on together, for the whole chat. Someone suggested a subagent. Would that do it?**

A skill is the better fit. Choose a skill over a subagent when you want to enhance Claude's knowledge for the current task and the expertise applies throughout the conversation. Once the skill activates, its instructions join the existing context, so they inform the work you and Claude are doing there.

Subagents in Claude Code run in a separate context, isolated from the main conversation. They receive a task, work independently, and return results, which suits delegated work rather than expertise that you want present in the ongoing conversation.